Before writing a parser, the developer of a podcast show-notes generator needs to know what Claude Platform sends back when asked for the company's throughput ceilings. The Rate Limits API endpoint `/v1/organizations/rate_limits`, called with Admin API credentials, returns an object with two top-level fields: a `data` array and `next_page`. A single-page example response, trimmed to one entry and one limiter, looks like this:

```json
{
  "data": [
    {
      "id": "rlt_01NwFawrTvAijwqn8AjKVBPS",
      "type": "rate_limit",
      "group": {
        "type": "model_group",
        "id": "rlg_01Hq7YkP3mZ9dTwRx4cVbN2s",
        "display_name": "Claude Opus 5.5"
      },
      "models": ["claude-opus-5-5", "claude-opus-5-6"],
      "limits": [{ "type": "requests_per_minute", "value": 4000 }]
    }
  ],
  "next_page": null
}
```

The parser should therefore expect five fields per entry: `id`, `type` (set to `rate_limit`), `group`, `models` and `limits`, where `limits` holds `{type, value}` pairs. The entry's `id` differs per organization, while `group.id` stays the same everywhere.